**My requests already carry `managed-agents-2026-04-01`. Do I need to add a second header before my agent can work in the background during tool calls?**

You don't. `managed-agents-2026-04-01` is required for async tools in Claude Managed Agents, and it's the only beta header listed for the feature. A beta header is what gives you access to experimental features and new model capabilities before they join the standard API, and async tools are in beta.

What you do need to add is a session setting. Async tools are turned on for one session at a time, when you create it, by setting `async_tools` to:

```json
{"type": "enabled"}
```

The session also needs a model that supports async tools on your platform.